Two or three deadlines per asset, the nearest upcoming ones, are all that Claude is told to store when the IP Counsel plugin (`ip-legal`) first builds a portfolio register. A 10-year renewal that lies decades ahead is not saved in advance; it is calculated on demand when a report runs. This rule against speculative storage governs the `next_deadlines` field in the initialise mode of the `/ip-legal:portfolio` skill, from Anthropic's claude-for-legal repository.